Some pull requests are skipped before any reviewing starts. Drafts, closed pull requests, automated PRs, trivial and obviously correct changes, and pull requests where `gh pr view <PR> --comments` shows a comment already left by Claude all end the run. Being generated by Claude is not a reason to skip; those pull requests get a review. This eligibility check is assigned to a haiku agent as the first step of the `/code-review` command in Anthropic's code-review plugin (anthropics/claude-plugins-official).